**Q: When the record is thin on an element, I figured /claim-chart would have Claude search the web or lean on typical cases to fill it in. Is that how it works?**

It is the reverse. The "no silent supplement" guardrail of the /claim-chart skill, in the litigation-legal plugin of Anthropic's claude-for-legal repository, says thin evidence gets marked `needs-evidence` or `gap` and is not extrapolated. Claude is told not to close a gap from web search, from training data, or from "how these cases usually go." A related guardrail on decision posture covers uncertainty: when it is unclear whether an element is met, Claude is instructed to flag it and not to decide. The `partial` state tells the attorney what part is missing.